Y Combinator is a startup accelerator. According to Anthropic's November 17, 2025 article "How three YC startups built their companies with Claude Code," it had launched over 5,000 companies since 2005, and those companies had a combined valuation of over $800B. The article named Airbnb, Stripe and DoorDash as household names among Y Combinator's alumni before turning to three newer startups that build with Claude Code.